A programmer building a Windows app for remote podcast interviews wants the app to know the moment recording begins, pauses or ends. In the Zoom Video SDK for Windows, cloud recording status changes arrive through a callback on the delegate, the class derived from `IZoomVideoSDKDelegate`. The callback is `onCloudRecordingStatus`, and it carries two arguments: a `RecordingStatus` value and a pointer to an `IZoomVideoSDKRecordingConsentHandler`, the object used to accept or decline recording.

The Zoom plugin's example keeps the delegate thin and forwards both arguments to `RecordingManager::OnRecordingStatus`, a method of its own wrapper class:

```cpp
void onCloudRecordingStatus(RecordingStatus status,
                            IZoomVideoSDKRecordingConsentHandler* handler) override {
    m_recordingManager->OnRecordingStatus(status, handler);
}
```

That method switches on the status, updates the wrapper's `m_isRecording` flag when recording starts, stops or runs out of storage, and deals with consent when a handler is present.